`max_retries` is the Anthropic SDK setting for automatic retries of Claude API requests, and its default is `max_retries=2`. The SDKs apply these retries to 429 errors and to 5xx errors, a range that includes 500 `api_error` and 529 `overloaded_error`. Retries use exponential backoff, meaning the wait grows longer with each successive attempt.